Charges won't go to a customer of a museum audio-guide generator, although the developer created the customer's record with a name and an internal ID. One detail sets this company apart: Anthropic restricted its organization so that it can only bill customers.

For such organizations, Linked billing (a Claude Platform OAuth beta on the Claude API) needs one more field on the user profile, the record that represents the paying customer. Besides the name and `reference_id`, the create request must include:

```json
"access_type": "passthrough"
```

A profile without that value can't be billed by an organization that Anthropic has limited to billing customers. Since this museum's profile already exists, the developer updates its `access_type` instead of creating another one. For museums that sign up later, the field goes into the create request from the start.